In the Claude Code VS Code extension, the Chrome setting **Enabled by default** changes when the browser connection happens. While it is on, every VS Code session connects to your browser through the Claude in Chrome extension as the session starts. Claude can therefore use the browser before you type `@browser`, the prompt-box mention that otherwise connects it on demand. This connect-at-start behavior requires Claude Code v2.1.287 or later. You reach the switch by typing `/chrome` in the prompt box.